**A pairing session on configuring JWT validation for agent grants**

Two engineers are configuring the token endpoint that receives workload authorization grants, the signed JWTs that Anthropic sends for agents in Claude Managed Agents (beta, by request).

**Priya:** Our library asks which algorithms to allow. Can it just follow the grant's header?

**Marcus:** No. Take the issuer's key that `kid` identifies, and require the grant's `alg` to equal the `alg` of that key. Right now that's `ES256`. We never accept `none`, and we never accept an HMAC algorithm.

**Priya:** With a good signature, do we still care about `typ`?

**Marcus:** Yes, the header has to say `oauth-wag+jwt`.

**Priya:** For audience I wrote "the list contains our URL".

**Marcus:** That's too loose. The `aud` claim must be exactly our server's issuer, the URL that identifies our authorization server. It can be a plain string or an array where our issuer is the only item. An array with a second entry fails.

**Priya:** And timing?

**Marcus:** The current time has to fall between `nbf` and `exp`. If we turn on validation of `iat`, the signing time, we allow a few seconds of clock skew.

**Priya:** Suppose someone resends a grant that hasn't expired.

**Marcus:** We look at `jti`, the grant's unique ID, and refuse one that we've already accepted.

**Priya:** Then we can issue the token once the library is satisfied?

**Marcus:** Only after the rest pass too. We still check the issuer, the `resource` parameter, `aud_tenant` if we use it, the customer's policy for the caller, and the scope. Every check comes before any token.